**Two common mistakes when waiting for Zoom SDK callbacks**

The Windows message loop guide in the Zoom plugin for Claude names two wrong ways to wait for a Zoom Windows SDK callback. The first is just sleeping, and the second is waiting on a `std::condition_variable`:

```cpp
// Wrong: just sleeping
while (!g_authenticated) {
    std::this_thread::sleep_for(std::chrono::seconds(1));
}

// Wrong: condition variable without messages
std::unique_lock<std::mutex> lock(mutex);
cv.wait(lock, []{ return g_authenticated; });
```

Neither form processes Windows messages, so the callbacks never fire. The guide's correct form is a message loop combined with the condition check.